**Q: Can I get the decks Claude makes in Claude Desktop to use our company colors and logo, without every employee setting it up separately? We're on a third-party deployment.**

You can, with design systems. Claude Desktop v7.37095.0 (2026-11-24) added design systems (beta) for Design and Slides, the beta features in third-party (3P) deployments for making designs and slide decks with Claude. With a design system, Claude uses your brand's colors, type and logos.

There are two routes. An individual adds their own design system in Settings. An administrator who wants to offer design system plugins to everyone lists those plugins in `artifactsDesignSystemPlugins`, which is the route that fits your case. Design and Slides were both off by default in that release, so they need to be turned on as well.